**Which role gets the Bedrock permissions under `assume_role`**

When a Claude apps gateway (Claude Code v2.1.281 or later) assumes an IAM role to sign an upstream's Amazon Bedrock requests, the Bedrock permissions belong on the assumed role. That set has to cover `bedrock:CountTokens`, and it grows to include `bedrock:ApplyGuardrail` if the upstream applies a Bedrock guardrail with a `guardrail` block. The role is identified by an ARN starting with `arn:aws:iam::`, or `arn:aws-us-gov:iam::` for GovCloud, such as `arn:aws:iam::222222222222:role/claude-gateway-bedrock`. That ARN is the value of `role_arn` under `assume_role`.